**Q: Our RAG stack is on Google Cloud's Vertex AI and another team uses AWS Knowledge Bases. I assumed Contextual Retrieval only works on Anthropic's own API. True?**

That assumption is mistaken. According to the Claude Cookbook guide "Enhancing RAG with contextual retrieval" (September 13, 2024), Contextual Retrieval, the method of adding chunk-specific context to improve retrieval, can be used with both AWS Knowledge Bases and GCP Vertex AI APIs.

The condition is that either platform needs a bit of customization. The guide suggests contacting Anthropic or your AWS or GCP account team for guidance. One cost caveat applied at publication: prompt caching, which helps manage the cost of this method, was available on Anthropic's first-party API and was listed as coming soon to AWS Bedrock and GCP Vertex.